Priya upgraded her phone last month and gave the old one back to her employer. She wants to see which devices are still allowed to steer her Claude Code sessions and cut off the old one today.

With Trusted Devices on, each browser, phone, or desktop app a member uses for Claude Code Remote Control enrolls its own credential, and members manage their own devices. Priya opens claude.ai/settings/account and goes to the **Trusted devices** section, which lists each enrolled device with its name, platform, and enrollment date. When she removes the old phone, its credential is revoked immediately.

Removal isn't a permanent ban: a removed device can enroll again later. A browser that enrolled in the background through a device-bound sign-in might not appear in this list at all; such a browser is logged out from the **Where you're logged in** list instead.